**Checking whether a federation rule is archived and who changed it**

An archived Anthropic federation rule rejects token exchange, and the sign of that state is a value in `archived_at`. Who created, last updated or archived the rule is recorded as a tagged `user_` or `svac_` ID in `created_by_actor_id`, `updated_by_actor_id` and `archived_by_actor_id`. Timing appears in `created_at` and `updated_at`, the enabled workspaces in `workspace_ids`, the rule's tagged ID in `id`, and the issuer's display name at read time in `issuer_name`. All are read-only attributes of `anthropic_federation_rule` in the Anthropic Terraform provider (public beta).